**See the test fail before trusting it**

A test for unwanted edits to a Claude conversation earns trust once it has caught one. Run a session through your own code against a preserved thinking model (`claude-sonnet-5-6` is one) and break it on purpose: a `system` prompt that appears only on request three will do. The response's `input_transformations` array should then report the thinking blocks that sit after that change. If it reports none, verify that your history actually holds a thinking block. Every Claude API request in this session needs the beta header `thinking-binding-controls-2026-08-01` and `prefix_mismatch_behavior` set to `"drop_block"`:

```json
{"thinking": {"type": "adaptive", "block_binding": {"prefix_mismatch_behavior": "drop_block"}}}
```